Coordinates in `browser_toolset_20260801`, the Anthropic TypeScript SDK's beta browser toolset, are viewport pixels measured in the frame of a full-viewport screenshot. A driver has two ways to stay consistent with that frame. It can capture the viewport, rather than the full page, at device scale factor 1, or it can scale the coordinates itself. The SDK never resizes an image on the driver's behalf, and the API rejects an image that exceeds the model's image limits.